An admin who sees a Claude Tag Google Cloud connection called `agents` is looking at one that was connected without a service account, from a provider whose resource name ends in `/providers/agents`. Claude Tag uses that final segment, the provider's ID, whenever **Service account to act as (optional)** was left empty. Had a service account been entered in that field, the service account would have supplied the connection's name instead.